Lena, a data engineer, has four Claude Code helpers auditing different ETL jobs. Every few minutes she clicks through them to see who has finished and whether any has died without saying so.

With Claude Code agent teams, she can watch the lead instead. Agent teams are experimental and need `CLAUDE_CODE_EXPERIMENTAL_AGENT_TEAMS=1` in settings.json or the environment. One session is the lead, and the helpers it spawns are teammates.

When a teammate completes its work and stops, it sends the lead an idle notification automatically, and that notification carries the teammate's final answer. Failures of one kind are reported too: if a teammate's turn ends on an API error, the lead is told that the teammate failed, and the error text comes with the notice. Lena can ask the lead which audits have come back, what each concluded, and what error ended any that failed.